An operator for a travel-expense product is preparing older configuration for a downgrade. Agents call a receipts tool through an authorization server, and she considers listing that server's addresses as token audiences in the old settings so that everything stays connected.

On self-hosted Claude Managed Agents, that would open a hole. With workload authorization grants (beta), a grant is a short-lived JWT that identifies an agent, and the authorization server accepts it in exchange for an OAuth access token. If the old release's `agent_identity.direct.audiences` includes the authorization server's addresses, an MCP server could present an agent token there as though it were a grant.

During a rollback, then, she makes sure that `agent_identity.direct.audiences` in the old release contains neither the issuer URL nor the token endpoint of any authorization server. The rule covers each authorization server in use.